A developer at a recipe publisher wants an agent's drafts graded against a checklist and revised until they pass. On Amazon Bedrock, her request fails with a 400 error, and she keeps rewording the description in the belief that it is malformed.

The feature she is using is Managed Agents outcomes, defined through a `user.define_outcome` event that describes what the agent should produce and carries a rubric for grading. Amazon Bedrock does not support outcomes. A request that sends this event there fails with a 400 error, so rewording will not help. When the error has details, `error.details.error_code` is `feature_unsupported_on_platform`. Her handler checks that details exist before it reads the code. The beta List Events endpoint on Amazon Bedrock still names `user.define_outcome` among its event types, but sending the event remains unsupported on that platform.